Two field edits and one POST to `/v1/messages` renew a live 5-minute Claude prompt cache entry from the command line. The output limit drops to zero, and streaming is removed because zero-token requests cannot stream. The headers must match the original request's, so an `anthropic-beta` header used earlier belongs in this command as well.

```bash
jq '.max_tokens = 0 | del(.stream)' last_request.json | \
  curl https://api.anthropic.com/v1/messages \
    -H "x-api-key: $ANTHROPIC_API_KEY" \
    -H "anthropic-version: 2026-10-21" \
    -H "content-type: application/json" \
    --data-binary @-
```

With `last_request.json` holding the previous request's body, this pipeline is the cURL form of a keep-alive (pre-warming) request.